`OTEL_LOG_MANAGED_SETTINGS` adds two items to Claude Code's `managed_settings_resolved` OpenTelemetry log events when set to `1`: the managed settings in redacted form, and a SHA-256 digest of the settings before redaction. It is disabled by default and requires Claude Code v2.1.274 or later. Set it in the shell, user settings, or managed settings, since a value in project or local settings doesn't turn it on.

```bash
export OTEL_LOG_MANAGED_SETTINGS="1"
claude
```